**Q: Filling in a feature matrix for Claude's effort parameter. Platforms, release status, ZDR?**

Effort, the parameter that controls how many tokens Claude uses in a response, is stable on each platform that offers it:

- Claude API
- Amazon Bedrock
- Amazon Bedrock (bedrock-runtime)
- Claude Platform on AWS
- Claude Models on Google Cloud (Anthropic managed)
- Claude Models on Google Cloud (Google managed)
- Microsoft Foundry

None of these rows needs a beta label. In the ZDR column, short for zero data retention, mark the feature as eligible and add a footnote, because restrictions apply to Covered Models.